**Q: My plan is to point agents at our existing test suite and start migrating. That suite is enough to tell us when we're done, isn't it?**

Often it isn't. Anthropic's July 16, 2026 guide to code migrations with Claude Code names a strong judge, the check that measures whether the port succeeded, as a prerequisite before starting. Without one, the project has no exit condition or measure of success. The judge must be able to evaluate the original code and the target code on equal terms. Test suites written in the original language often fall short here, because they depend on internal functions that won't exist in the target code.